Support for `inference_geo` on Claude Platform on AWS begins with Claude 4.6. The parameter, which pins a request's model inference to a geography such as `us`, is accepted by Claude 4.6 and later models only. A request that includes it while targeting an earlier model returns a 400 error. The platform's model list has entries on both sides of that line: Claude Opus 4.6 and Claude Sonnet 4.6 meet the requirement, while Claude Haiku 4.5 predates it.